Two services at a freight brokerage are about to give up their fixed reasoning allowance. The load-matching service stays on Claude Sonnet 4.6, while the rate-negotiation drafter also jumps to Claude Opus 5.6. The engineering manager has to label each change reversible or one-way in a risk log.

Both changes are migrations from extended thinking (`thinking.type` `"enabled"` with `budget_tokens`) to adaptive thinking (`thinking.type` `"adaptive"`, depth set by `output_config.effort`), and the model decides the label. Claude Sonnet 4.6 and Claude Opus 4.6 can roll back: restore the budget between turns and accept a prompt cache miss on the next request. Extended thinking is deprecated on those two models, but requests work. Claude 4.7 and later models, including Claude Opus 5.6, have no rollback, since they reject `"enabled"` with a 400 error. So load matching is reversible, and the drafter's thinking setting is one-way on Claude Opus 5.6.